**`client.Beta.Environments.Delete` and `Archive` in the Anthropic Go SDK**

`client.Beta.Environments.Delete` and `client.Beta.Environments.Archive` are two distinct beta methods in the Anthropic Go SDK. `Delete` sends DELETE /v1/environments/{environment_id} and returns `*anthropic.BetaEnvironmentDeleteResponse`. `Archive` sends POST /v1/environments/{environment_id}/archive and returns the environment type itself, `*anthropic.BetaEnvironment`. Each one takes a context, the environment ID and a `body` argument of its own params type.

```go
client.Beta.Environments.Delete(ctx context.Context, environmentID string, body anthropic.BetaEnvironmentDeleteParams) (*anthropic.BetaEnvironmentDeleteResponse, error)
client.Beta.Environments.Archive(ctx context.Context, environmentID string, body anthropic.BetaEnvironmentArchiveParams) (*anthropic.BetaEnvironment, error)
```